**Q: Okta hands my workload a token without complaint, yet Anthropic keeps denying the exchange. What should I suspect first?**

A: Start with `issuer_url` on your Anthropic federation issuer. A mismatch in that value is the most common Okta-side cause of a failed Workload Identity Federation exchange. It has to include the `/oauth2/<auth-server-id>` path of an Okta custom authorization server:

```json
{
  "name": "okta-prod",
  "issuer_url": "https://acme.okta.com/oauth2/aus1a2b3c4d5e6f7g8h9",
  "jwks": { "type": "discovery" }
}
```

The built-in default server counts as custom, and its path is `/oauth2/default`. Next, confirm where your token came from. The Okta org authorization server, whose token endpoint is `/oauth2/v1/token` with no server ID, is not usable. Okta publishes no signing keys for the tokens it issues directly, so external parties cannot validate them.